**SEP-2149: retiring an MCP Working Group**

SEP-2149, a Final process proposal for the Model Context Protocol (MCP) created 2025-01-15, explains how a Working Group (WG) is retired. Either the WG Lead or a Core Maintainer proposes retirement and supplies a rationale, and approval from a Core Maintainer or Lead Maintainer is required. WGs are also retired in two other circumstances: when they have had no active work for a sustained period, and when they have completed all planned deliverables. The SEP is kept as a historical record, so post-finalization changes are absent from it.